A user's first message can fail in a Claude Desktop session set up for 1M tokens when the LLM gateway refuses a beta header value and replies with a `400` holding only its own wording, for example `upstream rejected the request`. The session then keeps the value in place. It falls back, resending without the value and assuming 200K tokens, when the `400` message contains the rejected `anthropic-beta` value, `context-1m-2025-08-07`.